**Our Claude Tag Bundle lists an `aws_sigv4` credential. Why is it flagged read-only?**

Its type is the reason. The Claude Tag API (beta, Claude Enterprise only) can add four credential types: `bearer`, `basic`, `gcp_service_account_key` and `oauth2_jwt_bearer`. A Bundle credential whose `auth.type` is anything else comes back with `read_only` set to `true`. Both `aws_sigv4` and `oauth2_authorization_code` are examples of types outside those four.

In practice, you can list and read that AWS credential through the API, but an attempt to update or delete it returns `400` with `credential_read_only`. Changes and deletion for it happen in claude.ai, done by a person.